A new IT manager at an architecture firm inherits handover notes that disagree about who holds the top role in the company's Claude organization and who held it earlier. He wants to see how it changed hands.

The Compliance API activity feed records this as `primary_owner_transferred`, which means that the primary owner role was transferred to another member of the organization. He can filter the feed to that type:

```
GET /v1/compliance/activities?activity_types[]=primary_owner_transferred
```

Each activity names both sides of the handover. `new_owner_id` is the tagged ID of the member who became the primary owner, and `previous_owner_id` is the tagged ID of the member who was the primary owner before the transfer. These two fields hold IDs, not names. The separate `actor` field shows who performed the action.